root-cause-capa in Claude for Manufacturing deliberately reads two inputs raw rather than from the plugin's consolidated dataset. One is the historian export of sensor and process history, because no workbook tab carries a high-frequency sensor trace. The other is the inspection export, because a computed control chart needs the measurement as the gage wrote it, not in normalized form. On questions of identity, meaning which lot and which work order, the consolidated dataset still wins.